**One file for students, one for the teacher**

A short math check on equivalent fractions arrives as a pair of documents:

```
cfu_equivalent-fractions_student.html
cfu_equivalent-fractions_teacher.html
```

Each is a self-contained HTML file, and the middle part of the name is a topic slug made of a few lowercase words joined by hyphens. The two are never merged into one file, and the check is never written in markdown. This two-file rule is set in `references/output.md`, the output reference of the `k12-check-for-understanding` skill in Anthropic's anthropics/k12-teacher-skills repository on GitHub.